For a reader to click from any figure or statement in an earnings preview to its Appendix entry, a number such as `$152.3B` is never written as plain text. It is written like this:

```html
<a href="#ref-1" class="data-ref">$152.3B</a>
```

Qualitative claims get the same treatment, and reference IDs run in sequence, one per unique claim. The links are navy, show no underline, and gain a dotted underline on hover. The `earnings-preview-single` skill in the S&P Global plugin enforces this strictly as its Hyperlink Rule.